A junior accountant on a usage-based seat in a Claude Enterprise organization has avoided looking at his consumption figures. He half suspects that opening them will trigger a cap or move him to another tier, and he also wonders whether he is the only person who can see the numbers.

Opening Settings > Usage in Claude on the web or Claude Desktop is harmless on the first count: seeing his usage doesn't change his limits, his plan, or billing. He can check it as often as he likes.

On the second count, the figures aren't his alone. The page shows him only his own usage, but his organization's admins may also see his usage in analytics and in spend reports.